Getting up to speed on a new investment and tracking how a portfolio is performing are tasks that private-markets teams bring to Claude. Anthropic reports these two requests as part of archive research, the use case in which Claude Enterprise connects to internal document search, vendor data and the research management system. The account appears in "The AI investment firm," Anthropic's guide.